Most of what a developer does with the synchronous Messages API carries over to batches, most beta features included. A few things do not. Async tools cannot be used, a `max_tokens` value of 0 is unsupported, and so are the parameters `server_timeout_minutes`, `fallbacks`, `speed` and `stream`. A request that depends on any of these is not a fit for the Message Batches API in that form.